A fork, or a working group repository that the contributor can write to, is where a non-member of the `modelcontextprotocol` GitHub organization pushes a branch to supply a change to the Model Context Protocol (MCP) specification or docs. Each change should address a single concern. After pushing, the contributor links the branch in the issue or channel where the change was raised, then asks a member or maintainer to open a pull request that credits them.